Searching the web for add-ons to the Model Context Protocol (MCP), an IT administrator named Farid found many projects and could not tell which ones were official.

Official MCP extensions, the optional additions that define capabilities beyond the core protocol, live inside the Model Context Protocol GitHub organization at `https://github.com/modelcontextprotocol/`, in repositories whose names begin with the `ext-` prefix. Examples include `ext-auth`, `ext-apps`, `ext-tasks` and `ext-skills`. Farid should also know that a repository is not the same thing as a single extension. One repository can hold several related extensions, and these may be at different lifecycle stages (Experimental, Beta or Stable), so he needs to check the stage of each extension separately instead of judging a whole repository at once.